**`server.serviceAccountName` carries the cloud credential on Kubernetes**

`server.serviceAccountName` names the Kubernetes service account through which a self-hosted Claude Managed Agents server gets its AWS, Google Cloud, or Azure credential. Create that account with your cloud's workload identity annotation, which the chart's `values.yaml` names. This route is needed because the server chart passes no variables for those clouds. On Azure Kubernetes Service, set `server.azureWorkloadIdentity` to `true` as well:

```yaml
server:
  serviceAccountName: my-service-account
  azureWorkloadIdentity: true # Azure Kubernetes Service
```